**`resource_arn` in `anthropic_beta_bedrock_memory_store`**

`resource_arn` is a read-only String attribute of `anthropic_beta_bedrock_memory_store`, a data source in the public beta Anthropic Terraform provider that retrieves a memory store (a named container for agent memories) on Amazon Bedrock. It holds the ARN of the memory store itself, not the ARN of an IAM role. The value never changes. For a store that was created without one, it is null.

```
resource_arn (String)   read-only
```